"Do you allow dogs?" a guest asks a hotel's concierge bot. The one-line reply is right, but the evidence attached to it also covers smoking, checkout and parking. The developer files it as a bug and hunts for character offsets.

This is how search result citations work on the Claude Messages API, with supported models such as `claude-sonnet-5-6`. The house rules were sent as a `search_result` whose `content` array held a single text block, and the text block is the minimal citable unit. Claude cites whole blocks, never substrings within one. A `search_result_location` citation locates its evidence with `start_block_index` and `end_block_index`, which count blocks, and `cited_text` returns the full text of that range. It can therefore contain more than the answer actually used.

Tighter evidence comes from the input side: give the pet rule its own text block in `content`, separate from the other rules.